A podcast producer subscribed to Claude Pro on a Thursday, so she marked Thursdays on her calendar as the day her weekly usage refills. It refilled on a different day, and now she suspects that the clock starts whenever she sends her first message.

Both guesses are wrong. On the Claude Pro plan, the weekly limit resets at a fixed day and time that is assigned to the account. That schedule stays the same regardless of when she starts using Claude or when her subscription began, and she receives her full weekly allowance each cycle. To fix her calendar, she opens Settings > Usage, which shows her next reset time, and repeats that entry weekly. The plan's five-hour limit exists in addition to this weekly one.